Support engineer Fatima cannot tell from an MCP server's logs which of her company's three client apps sent a failing call. The client developers say they send only what is mandatory.

Beyond its two required fields, the Model Context Protocol (MCP) specification 2026-07-28 defines two optional per-request fields in `_meta`, the metadata object. `io.modelcontextprotocol/clientInfo`, of type `Implementation`, gives the client's name and version. `io.modelcontextprotocol/logLevel`, of type `LoggingLevel`, sets the minimum log level the server should emit for that request; MCP's logging utility is deprecated in this version.

Although `clientInfo` is optional, clients should include it on every request unless specifically configured not to. It is self-reported and unverified, which suits logging but not security decisions. Fatima asks each team to send it:

```json
"io.modelcontextprotocol/clientInfo": {
  "name": "ExampleClient",
  "version": "1.0.0"
}
```